**`resized_size()` in the Claude Cookbook zoom tool**

`resized_size(width, height, max_edge, max_tokens)` is a Python function in the Claude Cookbook zoom tool recipe, published November 22, 2025. It computes the size Claude resizes an image to before padding. An image already within the model's edge and visual-token limits comes back unchanged. An oversized image goes through a binary search along its long edge for the largest aspect-preserving size that fits. Portrait images are handled by swapping width and height first. In the excerpt below, `fits()` is an inner helper that checks both limits.

```python
aspect_ratio = width / height
lo, hi = 1, width  # lo always fits; hi never fits
while lo + 1 < hi:
    mid = (lo + hi) // 2
    if fits(mid, max(round(mid / aspect_ratio), 1)):
        lo = mid
    else:
        hi = mid
return (lo, max(round(lo / aspect_ratio), 1))
```